One organization on Claude Platform can't both handle a certain kind of data and have Enterprise Frontier Safeguards (EFS). Processing it means no EFS, and confirming that the organization doesn't process it means HIPAA readiness is ruled out there, a choice that is hard or impossible to reverse. Platforms whose customers send such data should have a plan to split that traffic before accepting the EFS terms. The data in question is protected health information, abbreviated PHI.